# Briefing: How the claude-for-legal M&A Schema Records Contract Type, Risk and Remedies

**Subject.** This briefing covers part of "M&A Diligence — Standard", the default column set for buy-side contract review in the tabular-review skill of Anthropic's claude-for-legal repository (corporate-legal plugin). "Target" means the company whose contracts are under review.

**Answer formats.** A column's `type` is one of five values. Columns marked `classify` draw on a fixed options list. The `verbatim` columns are `counterparty`, `governing_law` and `notices`. Only `effective_date` is a `date`. The `duration` type applies to `term`, `termination_notice` and `confidentiality_term`, while `liability_cap` and `minimum_commitments` are `currency`. The six columns below are all `classify`.

**Kind of contract.** Under `agreement_type`, a contract falls into one of 14 categories: `msa`, `purchase_order`, `license_in`, `license_out`, `lease`, `services`, `supply`, `distribution`, `nda`, `joint_venture`, `loan`, `guaranty`, `employment` or `other`.

**Indemnity and intellectual property.** The `indemnification` column asks who indemnifies whom, and for what. It accepts `none`, `mutual`, `target_indemnifies`, `counterparty_indemnifies`, `ip_only` or `third_party_claims_only`. Ownership of intellectual property created or used under the agreement goes in `ip_ownership`, as `each_owns_own`, `target_owns_work_product`, `counterparty_owns_work_product`, `joint`, `license_only` or `silent`.

**Disputes.** For `dispute_resolution` the choices are `litigation`, `arbitration_binding`, `arbitration_nonbinding`, `mediation_first` and `silent`.

**Insurance and audits.** The coverage that must be maintained is recorded in `insurance_requirements` as `none`, `general_liability`, `professional_liability`, `cyber`, `workers_comp` or `umbrella`. Finally, `audit_rights` shows whether either party may audit the other, using `none`, `counterparty_may_audit_target`, `target_may_audit_counterparty` or `mutual`.